**Following recording and screen sharing in a Zoom Client View meeting**

A web app that embeds Zoom with the Meeting SDK Web Client View can track recording and screen sharing through events. To learn the recording status it listens for `onRecordingChange`; for share content it listens for `onShareContentChange`; and to know when the sharing channel has become ready it listens for `receiveSharingChannelReady`, whose name begins with "receive" rather than "on". Registration goes through `inMeetingServiceListener` on `ZoomMtg`, the Client View's API object, and the callback receives a `data` argument.

```javascript
ZoomMtg.inMeetingServiceListener('receiveSharingChannelReady', (data) => {
  console.log('Sharing channel ready:', data);
});
```